A duplicate finder at a travel agency compares checksums of claude.ai project attachments, and it crashes on a Markdown itinerary because the checksum key is missing.

The parser assumed too much about the List project attachments response in the Claude Compliance API (Claude Enterprise only, using a Compliance Access Key with `read:compliance_user_data`). The top level holds `data`, `has_more` and `next_page`. In Anthropic's sample response, both entries carry `id`, `created_at`, `filename`, `mime_type` and `type`. The `project_file` entry, an uploaded PDF, adds `"size_bytes": 482133` and `"md5": "56367e4d2705cc9c025ad07424e944f0"`. The `project_doc` entry, a plain-text document, has neither:

```json
{
  "id": "claude_proj_doc_01YnT8sBcWvUtXzQpMkRfDgH",
  "created_at": "2026-04-10T08:09:11Z",
  "filename": "requirements.md",
  "mime_type": "text/plain",
  "type": "project_doc"
}
```

The fix is to read `type` first and not to require `size_bytes` or `md5` on a `project_doc` entry.